Re-enabling an OpenTelemetry destination that the Anthropic API has disabled is done through the Console or the API. The Anthropic Terraform provider offers one indirect route, `terraform apply -replace`, which results in an enabled destination. That route carries a risk: the existing destination is deleted before the new one is created, and if the API refuses the new one, export stops. The attribute that reports whether deliveries are received is `state` on `anthropic_beta_telemetry_destination`, which is read-only and which Terraform leaves unchanged.